**`disable-model-invocation` and `user-invocable`**

`disable-model-invocation: true` and `user-invocable: false` are the two frontmatter settings that restrict who can invoke a Claude Code skill. Frontmatter is the YAML block at the top of the skill's `SKILL.md` file. The first setting keeps Claude from invoking the skill on its own, and the second leaves invocation to Claude alone. With neither one set, the default applies: the user can type `/skill-name` to invoke the skill directly, and Claude can load it automatically when it is relevant to the conversation.